**Q: I've been editing the prompts for Anthropic's clinical-trial-forecast skill. My understanding is that citations are written as short bracketed references and only become footnotes at rendering. Correct?**

Correct. The skill's report style guide, `prompts/STYLE_GUIDE.md` in the anthropics/life-sciences repository, keeps citations in these short bracket forms:

```
[NCT…]
[PMID …]
[DOI …]
[URL …]
[guidance: …]
[registry: …]
```

The renderer turns them into numbered footnotes, and full details go in an appendix. These citation brackets are different from provenance tags such as `[estimate]` or `[reported: …]`, which the same guide bans from prose as machine shorthand. Citations stay bracketed, while provenance is given in words.